# Memo to the dashboard team: attribute usage to the model that ran

Our usage charts group traffic by the model named in the request. That breaks under server-side fallback (beta `server-side-fallback-2026-07-01`, on the Claude API and Claude Models on Google Cloud (Anthropic managed)), where a refused request is retried on a model from `fallbacks`.

Take a conversation that requests `claude-fable-5` and was once answered by `claude-opus-4-8`. Three kinds of turn need different bookkeeping.

1. **Handover turn.** Both models ran. Each attempt counts toward its own model's rate limits, the declined one included.
2. **Sticky turn.** Sticky routing sent the request straight to `claude-opus-4-8`. Nothing ran on `claude-fable-5`, nothing was billed for it, and only the `claude-opus-4-8` limits were touched. This happens for requests that set `fallbacks`, keep the model name, and begin with matching `system`, `tools` and messages.
3. **Blocked attempt.** A rate limit stopped it. Record one request and zero tokens.

Sticky turns are recognizable. `usage.iterations` has a `fallback_message` entry and none for the requested model, and `content` has no `fallback` block. In a stream, `message_start` already names `claude-opus-4-8`, since the route is chosen before the stream opens. Such a turn runs with the settings from that model's `fallbacks` entry.

Please don't model stickiness as permanent. It holds within a single workspace and lapses about 1 hour after the most recent request that it served. It's also best effort: `claude-fable-5` may run again on any turn. Charts should therefore read the model from each response rather than carry it forward from the previous one.